**`max_resumes` and `should_resume`**

`max_resumes` and `should_resume` are the limits of `BetaAutoResumeMiddleware`, the Anthropic Python SDK middleware that sends follow-up requests to finish a turn that stopped early. `max_resumes` is the most times one turn is resumed. `should_resume` is a function that decides on each occasion, and it can be async when the client is async. Pass either one or both.

When a turn reaches the limit, it is returned as it is. A message thread (beta, a conversation kept on the server) resumes its turns within these same limits.

```python
client = Anthropic(middleware=[BetaAutoResumeMiddleware(max_resumes=3)])
```